A consultant comparing Medicaid billing guidance for a physician group in Hawaii and New Hampshire wants to know how complete each state's published manuals are. `STATES.md`, the scrape checklist in the fraud-detection skill of Anthropic's anthropics/healthcare repository, attaches a limit to both.

Hawaii's Med-QUEST fee-for-service (FFS) Provider Manual has 21 per-chapter PDFs, named `PMChp##.pdf`, on one flat index. The checklist calls this manual residual because Hawaii is mostly a managed-care state.

New Hampshire's MMIS portal offers Volume I plus 30 Volume II PDFs organized by provider type. It has no standalone Physician, durable medical equipment (DME) or Pharmacy manual, so the consultant will find no single physician volume at https://nhmmis.nh.gov/portals/wps/portal/BillingManuals. Both states' rows note that curl returns 200 with no login.